# What `--configure-git` writes on a Claude Code self-hosted runner

A self-hosted environment runs Claude Code cloud sessions on runners that you deploy inside your own network. The feature is in public beta on Team and Enterprise plans. By default a runner manages repository checkouts but leaves git identity and credentials alone. Starting it with `--configure-git`, or setting `SELF_HOSTED_RUNNER_CONFIGURE_GIT=1`, makes it write global git config at startup, in four parts.

**Identity.** The runner sets `user.name = Claude` and `user.email = noreply@anthropic.com`, the same values that Anthropic-hosted sessions use.

**Signing.** Commits and tags get SSH-format signatures. A shim managed by the runner signs each commit via Anthropic's signing service, using the session's own credentials, and the signatures can be verified on GitHub against Anthropic's published SSH signing key. Signing needs git 2.34 or later. The runner checks the git version at startup and exits with an error when it finds an older one.

**Push negotiation.** On Claude Code v2.1.257 or later, the runner sets `push.negotiate = true`. Before packing a push, git then asks the git host which commits it already holds.

**Co-author hooks.** The runner points `core.hooksPath` at a directory it manages. The `commit-msg` and `prepare-commit-msg` hooks there add a `Co-authored-by:` trailer naming the session's creator. The email comes from `CCR_SESSION_ACCOUNT_EMAIL`, and the trailer is left off when that variable is unset. One exception applies: when the image already sets `core.hooksPath` and the runner doesn't use Anthropic-managed git (the mode in which Anthropic serves git for the runner's sessions), the runner keeps your value, installs no hooks, and prints a `[runner:git]` warning.

Push credentials are absent from this list. The flag doesn't configure them, so the operator still provides them in the image.